A freelance developer named Tomasz has written the body of a coding-rules file for his first Claude Code plugin, but he doesn't know what belongs in the block of metadata at the top.

That block is YAML frontmatter, and the `code-quality` plugin shows a sample. `code-quality` is the made-up standard example in the plugin-structure skill of the plugin-dev plugin (anthropics/claude-plugins-official). Its `skills/code-standards/SKILL.md` opens with three fields:

```markdown
---
name: Code Standards
description: This skill should be used when reviewing code, enforcing style guidelines, checking naming conventions, or ensuring code quality standards. Provides project-specific coding standards and best practices.
version: 1.0.0
---
```

The `name` is `Code Standards` and the `version` is `1.0.0`. The `description` starts by listing the situations the skill is for, then says what it provides. Tomasz can follow the same pattern with his own situations and wording.